# Design note: oversight layer for a multi-agent host

**Context.** Our host runs on the Claude Agent SDK for TypeScript and uses hooks, which are handlers triggered by events in a session, to observe what agents do. This note records which SDK additions the layer relies on.

**Settings changes.** We handle `ConfigChange`, the hook event added in version 0.2.49. It fires when configuration files change during a session, and it enables enterprise security auditing and optional blocking of settings changes. The first iteration only logs; blocking stays available for later.

**Team activity.** Version 0.2.33 added the `TeammateIdle` and `TaskCompleted` hook events. Our handlers are typed with the matching `TeammateIdleHookInput` and `TaskCompletedHookInput`.

**Attribution.** Log lines must name the agent involved. Version 0.2.69 added two fields to hook events with different coverage: `agent_id` is for subagents, while `agent_type` is for subagents and for `--agent`. We store both and treat neither as always present.

**Plans.** Version 0.2.76 added a `planFilePath` field to the `ExitPlanMode` tool input for hooks and SDK consumers. We record that path with the event.

**Input requests from MCP servers.** An elicitation is an MCP server's request for input. The 0.2.76 release added elicitation hook types and the `SDKElicitationCompleteMessage` system message, so we handle these requests programmatically.

**Approvals.** When a safety check triggers an ask response, the operator needs choices to pick from. Version 0.2.49 began populating permission suggestions in that situation, and we display them as the permission options.

**Version floor.** The plan path and elicitation support set the minimum at 0.2.76.